The Layers API example in the in-meeting apps guide of the partner-built Zoom plugin (anthropics/knowledge-work-plugins) draws on a Zoom meeting's video layer through an HTML canvas 2D context. One sample function, `drawNameLabel`, paints a participant's name label with `fillRect` for the background and `fillText` for the name. The example also mentions effects such as confetti, borders and icons, which overlay on top of the video.

```javascript
const canvas = document.getElementById('layers-canvas');
const ctx = canvas.getContext('2d');

function drawNameLabel(participant, x, y) {
  ctx.fillStyle = 'rgba(0, 0, 0, 0.7)';
  ctx.fillRect(x, y - 25, 150, 25);
  ctx.fillStyle = 'white';
  ctx.font = '14px Arial';
  ctx.fillText(participant.name, x + 5, y - 8);
}
```